**Per-message effort as the preferred way to change levels**

Per-message effort is the recommended choice over editing the top-level effort value from one Claude API request to the next. The reason is prompt caching. The feature, in beta on select models, expresses the change as an added `system` message, so all content ahead of that message is identical to what was sent before and the cached prefix keeps matching. Editing the top-level value offers no such assurance, since it can invalidate the cache in whole or in part.